The tool-activity counter in a product comparison agent reads lower than expected. Its C# code, which calls Claude through `client.Beta.Messages`, checks each reply block for one kind of tool item and ignores the rest:

```csharp
if (block.TryPickToolUse(out BetaToolUseBlock? tu))
{
    toolItems++;
}
```

`ToolUse` is one of many tool-related variants. In the Anthropic C# SDK, a beta reply's blocks are `BetaContentBlock`, a union of 18 variants that code narrows with `TryPick*` methods. Twelve of them concern tools:

- Calls: `ToolUse`, `ServerToolUse`
- Web results: `WebSearchToolResult`, `WebFetchToolResult`
- Code execution results: `CodeExecutionToolResult`, `BashCodeExecutionToolResult`, `TextEditorCodeExecutionToolResult`
- Other results: `AdvisorToolResult`, `ToolSearchToolResult`
- MCP variants: `McpToolUse`, `McpToolResult`, `McpToolListing`

A counter meant to cover all tool activity needs a `TryPick*` branch for each variant it wants to include, since these are distinct cases of the union.